**From remembering a step to having it run**

"I always run /verify after /simplify" describes something a developer does by habit. "/simplify always runs /verify when it finishes" describes a contract, in which the follow-up is built into the sequence of skills. Delba de Oliveira of the Claude Code team used this pair of phrases on July 22, 2026 to explain what changes when Claude Code skills are linked so that one calls the next, the pattern known as skill chaining.